Someone shopping for a car, whether new or used, can state what they want in everyday words and have Claude look for a match through a plugin built for that purpose. Plain-language description is the way the user expresses the request. The plugin that does this is CarGurus, which appears in the Claude marketplace with a short tagline summing up its scope: "Find, buy, and research cars."